Through the local `ide` MCP server that links the Claude Code CLI to VS Code, Claude gets two abilities. It can read the language-server errors and warnings shown in the Problems panel, for one file if desired, with the read-only tool `mcp__ide__getDiagnostics`. It can also run Python in the kernel of the active Jupyter notebook, once you confirm each run, with `mcp__ide__executeCode`, which is not read-only. These are the names that hooks see. The server's remaining tools never reach the model, since the CLI removes them.